When one Claude Code mod starts a child process and a different mod denies the call after the child has run, the first mod's rejection, as of version 2.1.290, states that the call did run and a plugin withheld its result. That wording applies to `$.process.spawn`. Overlong text got new treatment too: instead of a refusal or a silent drop, it is now clipped and logged by plugin hooks.